A developer of a live tutoring chat likes the explanations Claude gives for algebra problems. Students just wait too long for them. The developer's first idea is to cut back how much Claude reasons before replying, hoping that trims the delay.

The goal here is the same response, written sooner, and on Claude Platform that is what fast mode is for. Thinking, the step where Claude works through a problem before answering, is worth adjusting for other reasons: to see how Claude reached an answer, to fix shallow answers to hard questions, to stop paying for more reasoning than routine requests need, or to show users what is happening in long agent tasks. The tutoring chat has none of those problems. Since its explanations are already what the developer wants, the fitting move is to leave thinking alone and use fast mode.